Checking a checkbox in a fillable PDF, as Anthropic's pdf skill describes it, means supplying that field's own `checked_value`, which `extract_form_field_info.py` reports. In the skill's example, the field "Checkbox12" is to be checked if the user is 18 or over, and its entry contains:

```
"value": "/On"
```

Selecting a radio button works similarly: Claude picks one of the `value` entries listed under the group's `radio_options`. In both cases the chosen value goes into the `value` key of the field's entry in `field_values.json`, as FORMS.md in the anthropics/skills repository specifies.